The Paxton Legal Research listing in the Claude marketplace recommends a sequence for using the connector. First, the user starts with a jurisdiction and a specific question. Next, the user asks Claude to find relevant authorities, read the supporting passages, and distinguish holdings from arguments or quoted material. The last step belongs to the user, who follows the citations and personally reviews the cited legal material.